Before planning a stack with cloudflared, a proxy and an upstream MCP server, confirm that you have been allowed into the feature at all. It is offered on Claude Platform as a research preview only, which means developers have to ask first. The feature is called MCP tunnels, and the place to ask is https://claude.com/form/mcp-tunnels. Claude Enterprise users follow a separate guide for the tunnels in that product.